The `headers` parameter of the Claude API's beta Update a Telemetry Destination endpoint must produce a header set that stays within the same limits as on create. When a request sets a value, each stored value that it doesn't set counts as 4,096 bytes toward the 16,384-byte limit, because its real length can't be read. To change one header of a destination (an OpenTelemetry export target) that has four or more other headers, send the values of the others again in the same request.